# One provider block, four credentials: a comparison

Hold the configuration fixed and vary only the credential. The block below is for the Anthropic Terraform provider on the Claude API, and its `workspace_id` names a workspace called analytics.

```hcl
provider "anthropic" {
  organization_id = "00000000-0000-0000-0000-000000000000"
  workspace_id    = "wrkspc_00000000000000000000000"
}
```

In general the credential fixes the workspace, and the argument only confirms it, raising an error on a mismatch.

**A Developer API key scoped to a workspace.** The provider acts wherever the key is scoped. An analytics key passes, and a key from any other workspace stops the run.

**A service account key scoped to the organization.** Here, and for a personal key with the same scope, the argument selects the workspace. The provider acts in analytics, provided that the key can use it, and errors otherwise. The key can then also manage the organization resources that accept it. Remove `workspace_id` and the key is treated as an organization-level credential.

**A federation profile whose scope isn't just `org:admin`.** The federation rule's workspace applies. Suppose the rule spans analytics and a second workspace, or all workspaces. The choice then comes from the `workspace_id` setting inside the profile file. The block can't make that choice, and it passes only if the profile says analytics.

**A federation token whose sole scope is `org:admin`.** The block is not valid for this credential as written. The token is organization-level, so `workspace_id` has to go. It is still tied to a workspace that the block can't pin, and that tie matters for organization webhooks, which the token manages only when its workspace is the organization's default one.